**`enabled` in `configs`: switching off `zoom`**

`configs` is an optional parameter on the `computer_toolset_20260801` entry in a Claude API request, keyed by member name. Each member's `enabled` setting defaults to `true`, and `zoom` is no exception. An environment unable to produce zoom images should withhold the member here, which is better than leaving it on and returning errors:

```json
{
  "type": "computer_toolset_20260801",
  "configs": { "zoom": { "enabled": false } }
}
```

Should Claude still call a member that you withheld or never implemented, reply to that block with a `tool_result` that has `is_error: true`.